# Decision guide: which `publish_policy` field answers your question?

Two activity types in the Compliance API feed (`GET /v1/compliance/activities`) have a field called `publish_policy`. Both concern skills and plugins that members submit to the organization library, and both list the values "off", "open", "review" and "unspecified", but they answer different questions.

**What was the organization's Publishing setting when the member submitted?** Read `publish_policy` on `org_library_submission_created`. A value of "review" corresponds to the setting Requires review, and "open" corresponds to Open.

**How was this particular submission handled?** Read `publish_policy` on `org_library_submission_resolved`, where it is optional. It reports the actual resolution, whatever the organization's setting: "review" means that a library reviewer accepted or denied the submission, and "open" means that it was accepted on submission with no reviewer.

**How do I put the two side by side?** Match on `library_submission_id`. The feed records every decision, and whether a reviewer made it, as `org_library_submission_resolved` with the same ID as the created activity.

**Who was involved?** Stay on the resolved activity. The submitting member is `submitted_by_user_id`, and the library reviewer who decided is `reviewed_by_user_id`.

**Can an unset `reviewed_by_user_id` prove that nobody reviewed the item?** No. The field is unset in two situations: the submission was accepted without review, in which case `publish_policy` is "open", or the reviewer's account had been deleted by the time the record was written. Use the resolved activity's `publish_policy` to tell whether a review took place.